**Q: My Claude Code plugin has commands, scripts and templates, and right now the commands point to full paths on my laptop. Why bother switching to that plugin root variable?**

The variable is `${CLAUDE_PLUGIN_ROOT}`, which resolves to the plugin's absolute path. The command-development skill in Anthropic's plugin-dev plugin gives four reasons to use it: it works across all installations, it is portable between systems, it means no hardcoded paths are needed, and it is essential for multi-file plugins. A plugin with commands, scripts and templates is a multi-file plugin, so the last reason applies directly to yours. Replace each full path with one built on the variable:

```markdown
!`bash ${CLAUDE_PLUGIN_ROOT}/scripts/script.sh`
```